**Q: I heard the prior-auth-review-skill announces its lookups while it works, so a reviewer can follow along. Correct?**

That is correct. The `prior-auth-review-skill` in anthropics/healthcare displays a notification before and after each MCP connector call. This covers provider verification through the NPI connector, diagnosis code validation through the ICD-10 connector, and the policy search through the CMS Coverage connector. One pair reads "Validating diagnosis codes via ICD-10 MCP Connector..." and then "ICD-10 MCP Connector completed successfully - [N] codes validated".

Validation of CPT/HCPCS procedure codes gets the same treatment. The skill shows "Validating procedure codes via CMS Fee Schedule..." beforehand and "CPT/HCPCS codes validated via CMS Fee Schedule - [N] codes checked" afterward.